People who want Euromonitor International's global market intelligence available inside Claude can get it through a connector in the plugins area of the Claude marketplace. That connector is named Euromonitor Passport. Its listing page offers an "Add to Claude" link, and the connector draws on Passport's proprietary data and expert analysis when it answers market questions.